**The newest user turn as a cache-safe location**

The end of the newest user turn kept the prompt cache intact when Anthropic placed a 25-token status line there on October 20, 2026. All 101,000 cached tokens were read, and only the new text was written. A 25-token mid-conversation system message did the same. At the front or the end of the system prompt, those 25 tokens caused zero reads and 101,000 tokens written. The Messages API test covered Claude Fable 5.1, Claude Opus 5.5, Claude Sonnet 5.5, and Claude Haiku 5.5.